**True or false: five claims about interleaved thinking on Claude Platform**

Interleaved thinking is thinking that Claude does between tool calls.

**1. "Every Claude model has it."** False. It is limited to select models, where its status is either available or beta.

**2. "The Claude API supports it in Managed Agents as well as the Messages API."** True. Both APIs have it on Claude Opus 5.6, Opus 5.5, Opus 5, Opus 4.8, Opus 4.7 and Opus 4.6; Sonnet 5.6, Sonnet 5.5, Sonnet 5 and Sonnet 4.6; Haiku 5.5; Fable 5.2, Fable 5.1 and Fable 5; and Mythos 5.2, Mythos 5.1, Mythos 5 and Mythos Preview. Claude Opus 4.5 and Claude Haiku 4.5 are beta entries on the Messages API only.

**3. "Claude Opus 4.5 interleaves without a beta."** False. Like Claude Haiku 4.5, it needs the deprecated extended thinking and the beta, whose Messages API header is `interleaved-thinking-2025-05-14`. Interleaving under extended thinking always depends on a beta.

**4. "Amazon Bedrock matches the Claude API's list."** False. Its Messages API list has eleven models: Claude Opus 5.5, Opus 5, Opus 4.8, Opus 4.7, Sonnet 5.5, Sonnet 5, Haiku 5.5, Fable 5.1, Fable 5, Mythos 5.1 and Mythos 5. Claude Haiku 4.5 is in beta there, solely with extended thinking. Amazon Bedrock (bedrock-runtime) is a separate route with a list of its own.

**5. "It is eligible for zero data retention with no conditions."** False. The feature is eligible, but restrictions apply to Covered Models. It is also eligible for HIPAA readiness.